**Incident review: a CA expired on a Claude Enterprise MCP tunnel while renewal looked healthy**

*Environment.* One MCP tunnel in Claude Enterprise, with two installs of the tunnel stack on Helm. Both used the setup token certificate option, in which setup creates the certificate authority (CA).

*What happened.* Requests through the tunnel began failing. The team had alerts on failed Jobs of `mcp-tunnel-cert-renew`, the CronJob that renews the server certificate on Helm. None had fired, so certificates were ruled out at first. The cause turned out to be the older install's CA, which had expired.

*Why the alerts were quiet.* The renewal runs daily. When the server certificate has 30 days or less left, it signs a replacement with that install's CA, without a token, an API call or a proxy restart. It never checks the CA's own expiry date, so successful Jobs told the team nothing about the CA.

*Why claude.ai showed no warning.* The tunnel's page warns 30 days before the last valid connect token or CA expires. The newer install's CA lasted longer, and the page stays silent in that situation. The warning also never covers the server certificate.

*Actions.*

1. Keep the alerts on failed `mcp-tunnel-cert-renew` Jobs, and treat them as covering the server certificate only.
2. Read every CA's expiry date on the tunnel's page, which an Owner opens from **Organization settings > Tunnels** in claude.ai.
3. Set a reminder for each credential that the certificate option uses. The connect token, the server certificate and the CA can each break requests on their own by expiring.